**How to support visual, pointer-driven pages with the browser use tool**

A drawing area or slider calls for seeing, pointing and timing. Claude's browser use tool (`browser_toolset_20260801`, a client toolset for the Messages API) covers these tasks with members that are enabled by default. Your executor, the code that operates your browser, implements them as follows.

1. **Return images for capture calls.** Answer `screenshot` with an `image` block of the viewport. For `zoom`, crop to `region`, whose four values `[x0, y0, x1, y1]` are viewport pixels, and upscale the crop so that small text or controls can be inspected.

2. **Handle both kinds of pointer movement.** `hover` places the pointer without clicking and takes a `Target`, which is either a coordinate or a referenced element. `mouse_move` is narrower and takes just a `CoordinateTarget`.

3. **Implement the one-call drag.** `left_click_drag` supplies two coordinates. Press at `from`, drag to `target`, then release.

4. **Implement the custom drag.** `left_mouse_down` presses the left button at a coordinate and keeps it held, and `left_mouse_up` lets go at a coordinate. A path with a bend could use `left_mouse_down`, `mouse_move`, another `mouse_move`, and `left_mouse_up`. Neither button member accepts an element reference.

5. **Support timed actions.** `hold_key` keeps the key or chord in `text` pressed for `duration` seconds. `wait` pauses for `duration` seconds, as in this input:

```json
{ "duration": 2 }
```

Both durations range from 0 to 30.

6. **Validate before acting.** The API does not enforce these bounds, so check durations yourself and check coordinates against your viewport. A drag or hover result is a `text` block, and it may also carry a screenshot taken after the action.